**`organization_id` vs `organization_uuid` on a Compliance API activity: do they point at two different things?**

They have identical scoping. In an Activity object from the Compliance API Activity Feed, `organization_uuid` expresses as a UUID what `organization_id` expresses as a string such as `org_01Wv6QeBcDfGhJkLmNpQrSt8`. Normally that is the organization where the activity took place. Two cases differ. Events not tied to an organization, such as activities that belong to a member's account, have `null` there. On a copy of an activity, which the feed records for a linked organization, the value names the organization that received the copy. Declare both fields nullable in your types.